**`claude-mail-style` and `claude-chat-history-second` in macOS exports**

`claude-mail-style` and `claude-chat-history-second` are two pieces of Claude for M365 storage that the export script in the `claude-for-msft-365-install` plugin skips on macOS. An export made with the script alone does not contain them. To keep both, close Office and additionally copy the storage folder of each app. For Outlook, that folder is:

```
~/Library/Containers/com.microsoft.Outlook/Data/Library/WebKit/WebsiteData
```